`progressToken` is the key that carries a progress token on a `tools/call` request, the method for invoking a server's tool in Model Context Protocol (MCP) version 2026-07-28. It belongs in `params._meta`, alongside the `io.modelcontextprotocol/protocolVersion`, `io.modelcontextprotocol/clientInfo` and `io.modelcontextprotocol/clientCapabilities` keys, and does not go in `arguments`. These `params` show the placement:

```json
{
  "_meta": {
    "io.modelcontextprotocol/protocolVersion": "2026-07-28",
    "io.modelcontextprotocol/clientInfo": {
      "name": "ExampleClient",
      "version": "1.0.0"
    },
    "io.modelcontextprotocol/clientCapabilities": {},
    "progressToken": "oivaizmir"
  },
  "name": "build_simulation",
  "arguments": {
    "city": "Micropolis"
  }
}
```